**Q: Passing `--add-dir` is all it takes for Claude Code to load the `CLAUDE.md` from that extra directory, isn't it?**

Not by itself. Claude Code 2.1.20 added support for loading `CLAUDE.md` files from additional directories specified via the `--add-dir` flag, but the feature came with a condition. It requires setting an environment variable:

```
CLAUDE_CODE_ADDITIONAL_DIRECTORIES_CLAUDE_MD=1
```

So two things are needed under the 2.1.20 change. The directory must be specified with `--add-dir`, and `CLAUDE_CODE_ADDITIONAL_DIRECTORIES_CLAUDE_MD` must be set to `1`. If the `CLAUDE.md` in your additional directory is not being loaded, check that variable first.